A real estate portal has 250,000 listings that need fresh descriptions, and many come with photos. The developer plans to send everything to Claude as one giant background job and needs to know whether it fits.

It does not fit in one piece. The Message Batches API on Claude Platform processes groups of Messages API requests asynchronously, and each group, called a Message Batch, is limited to 100,000 Message requests or 256 MB in size, whichever is reached first.

By count alone, 250,000 requests need at least three batches. Size is a separate ceiling, so large requests can bring a batch to 256 MB well before it holds 100,000 of them. The portal's splitting code should track both the request count and the total size, and start a new batch before either limit is exceeded.